A furniture retailer's developer submits thousands of product description requests to Claude in one bulk job, then spots a typo in the prompt template a few minutes later. She wants to stop the job before the rest of the flawed copy gets written.

The bulk job is a Message Batch: the Message Batches API processes many Messages API requests asynchronously. The Anthropic Python SDK can cancel one by its ID through `client.messages.batches.cancel`:

```python
import anthropic

client = anthropic.Anthropic()

# message_batch is the object returned when the batch was created
cancelled = client.messages.batches.cancel(message_batch.id)
print(f"Status: {cancelled.processing_status}")  # "canceling"
```

The call returns a batch object, and its `processing_status` reads `"canceling"`. She should compare against that exact spelling if her script checks that the cancel request went through. The similar value `"canceled"` belongs to a different field: it is a result type on an individual request, read from `result.result.type`.